The owner of a small architecture studio keeps her firm's website on a visual site-building platform. She already uses Claude for other work and wants to know whether it can reach her site directly, so that she can stop copying ideas from a chat window into an editor.

The Webflow listing on the Claude marketplace answers this. It describes Webflow as a visual platform for building and running professional websites, and it says that Webflow MCP connects Claude directly to that platform. Webflow MCP is the link between the two: she describes a change in plain language, and the agent makes it in her actual site. The listing offers an "Add to Claude" button, which opens in a new tab.